Keeping every thinking turn is the default for Claude Fable and Claude Mythos models, Claude Haiku 5.5, Sonnet models from Claude Sonnet 4.6, and Opus models from Claude Opus 4.5. That matters for the Claude API's beta advisor tool, where an executor model consults an advisor model whose prompt can be cached. Earlier Opus and Sonnet models, and Haiku models up to and including Claude Haiku 4.5, behave differently. With thinking on and no explicit `clear_thinking` context editing configuration, they trigger advisor-side cache misses through the default `keep: {type: "thinking_turns", value: 1}`.